**Runner leases and key rollouts on a proxy pod**

A runner can exit and interrupt its sessions when the Claude Code self-hosted Agent Proxy is down for longer than the runner's lease. Keep that in mind in Kubernetes, where changing the proxy's key involves a rollout. The new key belongs in a new Secret, the pod spec is changed to point at it, and the key is checked only once the rollout has been waited out. Ahead of all this, verify that both conditions for a proxy pod still hold in the cluster. These steps are the Kubernetes path for replacing the Agent Proxy key.